No safeguard keeps chart 3 of a Claude Enterprise MCP tunnel from replacing a research preview install of chart 2 when it is deployed through Argo CD or as applied rendered output. Never deploy it there. For an install that can take the upgrade, preparation means producing the chart's output as a file first, working in the directory where `values.yaml` lives and substituting the verified version and digest:

```bash
helm template mcp-tunnel \
  oci://us-docker.pkg.dev/anthropic-public-registry/charts/tunnel:<chart-version>@<chart-digest> \
  -n mcp-tunnel \
  -f values.yaml > rendered.yaml
```

Swap `mcp-tunnel` for the install's own name if it differs. The file that `helm template` produces here is `rendered.yaml`.